A chief information officer at a regional bank has shelved the same project three times: moving the decades-old account system to something her engineers can maintain. Each estimate ran to years, and much of the money went to working out what the old programs do.

Anthropic's article "COBOL Modernization with AI: Breaking the Cost Barrier" addresses this stall. It argues that legacy code modernization sat still for years because understanding legacy code cost more than rewriting it, and that AI flips that equation. The reasoning is that exploration and analysis consume most of the effort, and tools such as Claude Code, Anthropic's agentic coding tool, can automate those phases. Anthropic's claim about timing is specific: with AI, teams can modernize their COBOL codebase "in quarters instead of years."